**Q: Our Common Room workspace already has a pile of segments and I'd hate to get surprise duplicates. My understanding is that Claude checks with me before the roi-attribution skill makes a new one. Do I have that right?**

Yes. The roi-attribution skill in Common Room's partner-built plugin tells Claude to ask you before it creates a segment of attributed accounts. When asking, Claude shows you two things: the proposed segment name and the count. The skill also has Claude check whether a segment with that same name already exists, using `commonroom_list_objects`. The name under review is built from the attribution's definition, slice and window, and the segment itself is created with `commonroom_create_segment`.